The `discover-brand` skill belongs to Brand Voice, a Tribe AI plugin for Claude Cowork, and orchestrates a search for brand materials across connected enterprise platforms. Its workflow ends with a step titled "Offer Next Steps". After presenting the discovery report, which is the structured result of the search, Claude is instructed to offer four options: generate guidelines now, resolve open questions first, save the report, or expand the search.